An update to an organization's settings leaves an entry in the compliance activity feed that the Claude API serves at `GET /v1/compliance/activities`. Someone looking for those entries passes their type name in `activity_types[]`, a filter that cannot be used together with `exclude_activity_types[]`, and keeps paging until `has_more` is `false`. The type name for such an update is `claude_organization_settings_updated`.